Two keys matter after you restore self-hosted Claude Managed Agents from a backup that predates a key rotation: the one in use on the day of the backup and the most recent one. If the old server logs `sealed under a different encryption key`, supply both and start it once more, editing the old `.env` for Docker Compose or the `cma-server-keys` Secret for Kubernetes. The most recent key belongs in `CMA_STORE__CREDENTIALS_ENCRYPTION_KEY`, and the backup-time key belongs in `CMA_STORE__CREDENTIALS_ENCRYPTION_KEYS_RETIRING`.